The Plugins API is available to Claude Enterprise organizations only, and that restriction covers Validate Plugin Marketplace Archive, its endpoint for checking whether a zipped plugin marketplace would synchronize into claude.ai. Claude Platform (Claude Console) organizations cannot use the Plugins API. Organizations that have HIPAA readiness enabled are also excluded from it.